Diego, a freelance developer, has just received a Claude API key from a client. Before writing any application code, he wants to see from his terminal which models he can use, instead of copying names from an old project.

List Models (beta, `GET /v1/models`) fits: its response shows which models are available for use in the API. With the key stored in the `ANTHROPIC_API_KEY` environment variable, one curl command does it:

```bash
curl https://api.anthropic.com/v1/models \
    -H 'anthropic-version: 2026-10-21' \
    -H "Authorization: Bearer $ANTHROPIC_API_KEY"
```

The `anthropic-version` header is set to `2026-10-21`, and the key travels as a bearer token in the `Authorization` header. More recently released models come first. With no query parameters, Diego gets a page of up to 20 items covering `active` and `deprecated` models; `retired` ones appear only when requested explicitly through `lifecycle[]`.